An agent that needs to remember, recall, search and link entities, keep a bi-temporal journal with an audit trail, or manage state can draw on a set of 122 canonical tools offered over MCP, the Model Context Protocol. Storing entities and traversing a knowledge graph are part of the same set, and its search is hybrid, pairing FTS5 with dense vectors. All 122 tools come from Perseus Vault, a memory plugin listed in the Claude marketplace.